**Q: When Claude Code runs several tool calls in parallel and one Bash command fails, the rest of the batch gets cancelled. That's the expected behavior, right?**

That was the earlier behavior, but it no longer holds. Claude Code 2.1.161 changed parallel tool calls so that a failed Bash command does not cancel the other calls in the same batch. Each tool now returns its own result independently. In a batch containing several calls, then, the failing Bash command returns its own result, and the other calls return theirs without being cancelled on its account. Cancellation caused by a failed Bash command describes versions before 2.1.161.